A help-desk tool at an architecture firm lets staff paste a Slack channel ID, such as `C05HJKL6MNP`, to see Claude's configuration there. The developer has to turn that into something readable, and has to handle channels that produce no match.

The Claude Tag API (beta, Claude Enterprise organizations only) reads a channel by its own `slch_` ID, for example `slch_011CZkZmRt4vNq8sHbYw2KdX`. The tool follows this order:

1. Get the `slch_` ID from a lookup by Slack ID.
2. If the firm is in a Slack Enterprise Grid, also try the Grid's ID.
3. If nothing is found, read the workspace with inherited values instead.

The fallback makes sense because a channel that isn't set up stores no settings and follows its workspace. When a match exists, the tool reads the channel with `include_inherited` set to `true` to get the settings that apply.